**A schema that one model accepts and the next rejects**

A recruiting platform turns résumés into records using a schema in which the optional graduation year is marked with `nullable`. The schema works with structured outputs, the Claude API feature that has responses follow a supplied schema, on Claude Sonnet 5.5. Sent to Claude Sonnet 5.6, the same request returns a 400 error.

The keyword `nullable` isn't part of JSON Schema. With structured outputs or strict tool use, Claude Sonnet 5.6 returns a 400 error for most keywords outside JSON Schema, including ones that Claude Sonnet 5.5 accepts.

The developer goes through the output schema and every strict tool definition, removing or replacing each nonstandard keyword. Where the cleanup changes a tool definition, she rolls it out in new conversations, because on Claude Sonnet 5.6 changed tools before a resent thinking block cause a "bound to a different conversation" 400 error by default.